One catch-all handler named "answer the tool" serves a craft brewery's inventory agent. It must cover two cases: the agent asks a custom tool how many kegs are in the cold room, and the agent attempts a call that the head brewer has to sign off on first.

Claude Managed Agents treats these as separate events, so the handler needs two branches. For the keg count, the application provides the result of the custom tool call in a `user.custom_tool_result` event. For the sign-off, it sends `user.tool_confirmation`, which approves or denies a tool call that paused for approval.

Approval pauses happen under `always_ask`, and also under `auto` when the server reached no determination. An app that uses `auto` therefore still needs its confirmation branch. Both events go to `POST /v1/sessions/{id}/events`, and a session blocked on either one sits idle with `stop_reason: requires_action`.